The Sentry triage quickstart lives at `managed-agents/sentry` in the anthropics/claude-quickstarts GitHub repository. It is a scheduled Claude Managed Agents deployment: a cron schedule fires the deployment, which starts a Managed Agents session. Inside that session the agent searches Sentry through Sentry's hosted MCP server and, when it is available, asks Seer for root-cause analysis. The session ends with a report written to `/mnt/session/outputs/TRIAGE_REPORT.md`.